**Q: We've got lots of open conversations that started on Claude Fable 5.1, plus some on Claude Opus 5.5. Do users have to start over when we switch to Claude Fable 5.2?**

They don't. A Claude Fable 5.1 or Claude Opus 5.5 conversation can continue on Claude Fable 5.2. Conversations moving from `claude-fable-5-1` to `claude-fable-5-2` also keep their earlier reasoning, because Claude Fable 5.2 reads the thinking blocks that Claude Fable 5.1 produced.

One exception matters if your code edits history. Claude Fable 5.2 runs a prefix check on each request to catch mid-conversation edits. A conversation in which you changed `system`, `tools` or earlier messages can fail that check and get a 400 error once it lands on Claude Fable 5.2.